**Newer web search version, but no filtering step. Possible?**

Yes. On `web_search_20260209` and later, the Claude API's web search tool defaults to dynamic filtering, where Claude runs code to filter results before reading them. Set `allowed_callers` to `["direct"]` on the tool and Claude calls web search directly, with that step turned off:

```python
tools=[{
    "type": "web_search_20260209",
    "name": "web_search",
    "allowed_callers": ["direct"],
}]
```

For some models the setting is mandatory. A model that doesn't support programmatic tool calling, meaning calling tools from code it runs, requires `["direct"]`. Leave it out with such a model and the API rejects the request with a 400 error whose message tells you to set the field.